A failed request can still leave a new Slack channel set up for Claude. That happens in the Claude Tag API, which is in beta and limited to Claude Enterprise organizations, because setting up a channel and applying its settings are consecutive steps of one request. When only the settings step fails, the result is called a channel setup error. A client that needs the new channel's ID after such a failure reads it from `error.details.slack_channel_id`, which sits next to `error.details.error_code` in the response to Set Up Slack Channel.